# Questions department leads ask about scaling Claude workflows

**What does my team need in order to automate a task with Claude?**
Connectors give Claude access to the team's tools, for example Slack, GitHub, Google Drive or Salesforce, so that the data is within reach. Skills supply the instructions for a specific task, and they work for simple jobs as well as multi-step workflows.

**One analyst built a useful skill. How does it reach the whole department?**
It follows the skill flywheel: Build, Vet, Promote, Spread. The expert builds the skill and shares it with teammates. A few colleagues test that it is effective and safe. The department's champion, an enthusiastic adopter who drives peer adoption, promotes it to the team plugin (a package of skills and connectors), which distributes it to every teammate. The goal is a library of vetted skills, each screened and approved by a department champion or admin.

**Can a skill apply to every department?**
Yes. Admins can provision a skill for every Claude user. A design team's branding skill distributed this way means that Finance charts abide by the branding guidelines. Performance review skills and a company wiki, made from a connected knowledge base plus skills that search and synthesize it, are further examples.

**Which distribution routes do admins have?**
They can use admin-provisioned skills, group-scoped plugins or a GitHub-synced marketplace.

**How much of a workflow should Claude run alone?**
The rollout decides, step by step, what admins own, what champions own and what Claude runs on its own, and evidence then shifts the line. Reliable output earns Claude a wider share, and errors send the step back to a person.